**`data/connect-token` in a Docker Compose tunnel**

`data/connect-token` holds the connect token for a Claude Enterprise MCP tunnel deployed with Docker Compose. Create it from the deployment directory before starting the stack, with mode 0400 and UID/GID 65532:

```bash
(
  sudo -v && printf 'Connect token: ' && read -rs TOKEN; echo
  [ -n "$TOKEN" ] && printf %s "$TOKEN" |
    sudo install -m 0400 -o 65532 -g 65532 /dev/stdin data/connect-token &&
    sudo ls -l data/connect-token
)
```

`read -rs` takes the token silently. Once the listing shows the current time and a size above zero, bring the stack up:

```bash
docker compose up -d
```